Reviewing robots.txt, the file that tells crawlers what they may visit, an SEO consultant finds a request from his client, a bicycle retailer, to shut out anything connected to Claude. The same client also wants its products to show up correctly when people search.

Those two wishes collide over Claude-SearchBot. This Anthropic robot navigates the web and analyzes online content to make search responses more relevant and accurate for users. Disabling it stops Anthropic's system from indexing the site's content for search optimization, which may lower both the site's visibility and its accuracy in user search results.

The consultant advises leaving out the following rule unless the client accepts that cost:

```
User-agent: Claude-SearchBot
Disallow: /
```

Claude-SearchBot is separate from ClaudeBot, the robot that collects possible training content, so the retailer can decide on each one individually.